# Code review: shared scroll settings for Claude Code fullscreen rendering

A teammate proposes two changes to the team's dotfiles for people who use fullscreen rendering, the research-preview renderer of the Claude Code CLI.

Shell profile:

```bash
export CLAUDE_CODE_SCROLL_SPEED=15
```

`settings.json`:

```json
{
  "wheelScrollAccelerationEnabled": false
}
```

**Comment 1: the value is legal but high.** The variable multiplies the base wheel scroll distance and takes any positive value up to 20, so 15 is in range. For comparison, `3` matches the default in `vim` and similar applications. Teammates whose terminals already amplify wheel events may want the opposite, a fraction such as `0.25`, so one shared number may not suit everybody.

**Comment 2: `/scroll-speed` can't represent 15.** That command writes the same value and persists it to `~/.claude/settings.json`, but its dialog stops at 10. Anyone who opens it under this profile sees 10, and pressing save stores 10.

**Comment 3: JetBrains users get nothing from the export.** In the JetBrains IDE terminal, Claude Code ignores `CLAUDE_CODE_SCROLL_SPEED` and applies scroll handling of its own. That terminal emits scroll events far more often than other emulators, so a multiplier chosen elsewhere would overshoot.

**Comment 4: the JSON setting changes something separate.** Apart from the base speed, Claude Code raises the scroll rate during a quick spin of the wheel, which makes a fast spin go farther than an equal count of slow notches. `false` disables that and keeps every notch at a constant rate. Note the requirement of Claude Code v2.1.174 or later in the commit message.

**Suggested change:** lower the export to `3` and let individuals tune from there.